`compaction={"type": "summarize"}` is added only conditionally in a Python loop for on-demand compaction (Claude API beta). Output tokens count because the next request resends the reply. The 2,000 limit is deliberately low; set a real one near the input budget.

```python
history.append({"role": "user", "content": question})
response = client.beta.messages.create(
    model="claude-opus-5-6", max_tokens=8192, system=SYSTEM,
    betas=["compact-2026-09-04"], messages=history,
)
history.append({"role": "assistant", "content": response.content})
total = response.usage.input_tokens + response.usage.output_tokens
if total > 2000 and turn < len(QUESTIONS):
    summary = client.beta.messages.create(
        model="claude-opus-5-6", max_tokens=16000, system=SYSTEM,
        betas=["compact-2026-09-04"], messages=history,
        compaction={"type": "summarize"},
    )
```

`QUESTIONS` lists the user turns, and `turn` counts them from 1.